`is_private` is a boolean in the Claude Compliance API's project details that describes who can see a project. When it is false, the project is visible to all organization members. When it is true, the project is accessible only to the creator and specified collaborators. The value is always true when `is_coordinated` is true, that is, when the project's conversations are remote sessions rather than chats.